**I put the message threads beta header on the first request. Follow-ups don't need it since the thread already exists, right?**

They do need it. Message threads, the beta feature of the Claude Messages API that holds a conversation on the server for a short time, require `message-threads-2026-08-12` on every request of the thread. That covers the create request, each continue request, and any new create request you send to rebuild an expired thread.

```
anthropic-beta: message-threads-2026-08-12
```

The set of `anthropic-beta` values is also one of a thread's fixed fields. It has to be the same on every request, and changing it returns a 400 with `thread_fingerprint_mismatch`. Set the header once in the code that sends all of the thread's requests.